Visitors to a museum's virtual tour can see the guide's lips moving but hear nothing. Fatima, the museum's web developer, reproduces the problem and finds that her browser refused to start the sound on its own.

The Zoom Video SDK for Web signals this case with `auto-play-audio-failed`, an event that fires when the browser blocks audio auto-play. The example in the Zoom plugin, a partner-built Claude plugin in Anthropic's knowledge-work-plugins repository, handles it by showing a button that the user clicks to enable audio:

```javascript
// Auto-play blocked by browser
client.on('auto-play-audio-failed', () => {
  // Show button for user to click to enable audio
  showAudioEnableButton();
});
```

The handler in the example takes no arguments. Fatima registers it with the tour page's other audio listeners, so a visitor whose browser blocked the sound gets a button to click.